**Q: My coworker and I both run Claude Code v2.1.230 on a Team plan. Her Mac starts in auto mode and my native Windows install doesn't. Why?**

The minimum version differs by platform. The built-in `auto` default needs Claude Code v2.1.228 or later on macOS, Linux, and WSL, while native Windows needs v2.1.233 or later. Below those versions, the built-in default is Manual mode, where Claude asks before most edits, shell commands, and network access. Version 2.1.230 clears the macOS threshold and misses the Windows one.

Updating to v2.1.233 meets the platform requirement. Before v2.1.283, though, the `auto` default also applies only on Pro, Max, Ultra, or Team plans in sessions that fetch feature flags. With v2.1.283 or later, it applies to terminal and VS Code sessions without those two conditions.